**Our router bounces conversations between Claude Opus 5.5 and Claude Fable 5.2. What survives each hop?**

It depends on direction. Going from `claude-opus-5-5` to `claude-fable-5-2`, the earlier reasoning is preserved, because Claude Fable 5.2 reads Claude Opus 5.5's thinking blocks.

Going the other way, Claude Opus 5.5 can't read Claude Fable 5.2's blocks. Text and tool calls remain, but the Messages API removes those thinking blocks before the model receives them. The request still succeeds, and you aren't billed for the dropped blocks. Turns after the switch run without Claude Fable 5.2's reasoning, and you should expect the first turn after the switch to cost more and take longer.